**I'm new to all this and SEO numbers honestly confuse me. If I add Ahrefs to Claude, am I right that it can pull several reports together in one chat and help me make sense of them?**

That matches what the Ahrefs plugin's listing in the Claude marketplace says. It states that Claude "combines multiple Ahrefs analyses in a single conversation", and it names three things Claude does along the way: asking clarifying questions, cross-referencing data points, and turning complex SEO (search engine optimization) metrics into actionable insights. By the listing's account, then, Claude may ask what you mean before proceeding, check figures from one analysis against another, and turn the metrics into insights you can act on, all within the same chat.